**Following a diligence item from request to completion**

An item on a diligence list can be marked Not Started, Requested, Received, In Review, Complete or Red Flag, listed in that order. Alongside its status, each item gets a row recording its name, its workstream, its priority, its owner and any notes, under the column headings Item, Workstream, Priority, Status, Owner and Notes. This tracking format is Step 3 of dd-checklist, the due diligence skill in the private-equity plugin of Anthropic's GitHub repository anthropics/financial-services.